**I pay for Claude through the App Store on my phone. Can I still get the pay-as-you-go extra usage, and can it top itself up?**

You can get it, but automatic top-ups aren't offered in the app. The feature is called usage credits, and it lets subscribers on Pro, Max or Ultra keep working after they reach their included limits. If you bought your paid plan through the App Store or Play Store, you can buy credits and set a spend limit in the Claude mobile app, where in-app purchases are available. Auto-reload, which buys more credits when your balance falls below a threshold you set, is only available on the web.